Admins often need to answer questions such as: who may invoke Claude, are DMs permitted, which channels may Claude search, how does it behave in guest channels, and which Slack workspaces are paired? They may also turn Claude on or off for a channel, workspace, or the organization, and set each one's **Claude Tag version**. All of these belong to the workspace pairing and restrictions settings on the Claude Tag admin page. An exception applies to certain organizations on the Team plan, which see one on-or-off switch where others see per-scope settings.